**SEP-2243: advantages of headers over the URL path**

SEP-2243, the Model Context Protocol (MCP) proposal created 2026-02-04, mirrors request data into HTTP headers instead of encoding it in the URL path. It credits headers with five advantages: all widely used load balancers can route on them; clients and servers can support multiple MCP versions more easily; the existing Streamable HTTP endpoint structure does not change; values may contain `/`, `?` or `#`, which URLs would need encoded; and very long values avoid URL length limits. The SEP is Final and historical, with the current specification authoritative.